**Is accuracy the only number worth tracking when I evaluate Claude for support ticket routing?**

No. Anthropic's example evaluation for ticket routing tracks two key metrics: accuracy and cost per classification. Accuracy comes from comparing the intent label Claude predicts for each test ticket with the actual intent. Cost per classification is calculated from the input and output tokens that each Claude API call used, which the response reports in its usage statistics. These two are not a complete list for every team. Depending on which factors matter to you, you might need to assess Claude on other axes as well, so treat the pair as the starting point for your own evaluation.